**No second stream to open after a Claude refusal**

Your code keeps reading the same stream when a refused request is retried on another model. The new model's events are added to it, so two handovers yield two `fallback` blocks but still a single `message_start`, with `usage.iterations` arriving in the last `message_delta`. Text already produced can be continued by the fallback model when the refusal permits. If the API turns down that continuation form, one more attempt goes out without it. The piece doing this merging is the Claude SDKs' client-side fallback middleware, in beta.